A sourcing event in Anthropic's claude-for-manufacturing plugin can begin with a quote, with a supplier-caused flag, or directly, and the selection record of the buyer's decision states which. A quote is written as `{kind: quote, inquiry_ref, line_no, operation}`, a flag as `{kind: supplier_caused_flag, ncr_ref}`, and a direct start as `{kind: direct}`. The required object holding one of these is `triggered_by`. The supplier-bid contract's sample data uses the quote form:

```yaml
triggered_by: { kind: quote, inquiry_ref: EH-RFQ-0912, line_no: 1, operation: "black oxide (OUTSIDE-FINISH)" }
```